Subscribing to raw data is the last thing a Linux Zoom bot does in its startup sequence, and three steps come before it. The bot must have joined through JoinMeeting, whose callback is onInMeeting. Joining follows AuthSDK, the JWT authentication step, whose callback is OnAuthComplete. Authentication in turn follows InitSDK. The Zoom plugin for Claude presents this order as the core workflow of the Zoom Meeting SDK for Linux.